**`availableModels`, `model`, and `maxEffortLevel` in Claude Code managed settings**

These three keys govern models through managed settings, the organization policy that takes precedence over a developer's local Claude Code configuration. `availableModels` handles model restrictions, `model` sets a default, and `maxEffortLevel` caps the effort level. Administrators use them for sessions on Amazon Bedrock, Google Cloud's Agent Platform, Microsoft Foundry, or Claude Platform on AWS, because the Claude Enterprise admin controls (organization model restrictions, organization default model, and organization effort limits) don't reach sessions on those providers.